**Round four stopped right away with status 2 after three clean rounds. Did my app crash?**

That status points at the harness. When the eval scaffold's runner in `/claude-api hillclimb` exits 2, the hash of its harness (the runner, nearby lockfiles and the files in `_state.json.harness_paths`) no longer matches the hash last recorded with `--approve-harness`. One of those files changed since the last approval. The run remains blocked until you have looked at the diff and said it is OK. Recording the new hash with `--approve-harness` is your action as the user, so Claude must never pass that flag from an unattended round to get itself moving again.